**When a library submission ends before review**

A skill or plugin waiting for a decision on entry to the organization library can be withdrawn before a reviewer acts, and Anthropic's Compliance API logs the withdrawal. The entry identifies the submission by `library_submission_id` and the member's item by `source_plugin_id`, while `source_kind` shows "skill", "plugin" or "unspecified". The cause is given in `reason` as one of three values: "requester", "source_removed" or "unspecified". To list these entries, filter `GET /v1/compliance/activities` by the type `org_library_submission_withdrawn`.

```
GET /v1/compliance/activities?activity_types[]=org_library_submission_withdrawn
```